The quote-build skill of the Claude for Manufacturing plugin draws machine hours from a ladder whose rung 3 is the confirmed design. A quote line with no geometry estimate has no rung 3. The skill tells Claude to say that the design step did not run and why. The ladder then runs on what exists, after Gate 3 in Chain 1, the RFQ-to-quote chain. Gate 3 is the confirmation of the design, tolerance reading and operation list at step 8.